A mobile game studio generates character dialogue with Claude on AWS. Players are spread across the world, the studio cares most about uptime and cost, and nothing ties its data to one location. The developer has to decide how requests get routed.

Claude in Amazon Bedrock offers two endpoint types. A global endpoint routes dynamically across all available regions for maximum availability and has no pricing premium. A regional endpoint resolves to the single AWS region the caller specifies. It exists for data-residency requirements and costs 10 percent more than global.

Global fits the studio. Pinning traffic to one region would add 10 percent to the price and give up dynamic routing, in exchange for a residency property the game does not need. The developer should confirm that the chosen model has a global endpoint; Claude Haiku 4.5 and Claude Sonnet 5 both do.